A backend developer at a ferry-ticketing company, Aoife, writes Go all day and would rather compile tools than pipe an install script into her shell. She needs the `ant` CLI to sign in to the Claude API for a timetable-question prototype.

The CLI can be installed from source with `go install`, which requires Go 1.26.11 or later, so she checks her toolchain version first. Then she runs:

```bash
go install github.com/anthropics/anthropic-cli/v2/cmd/ant@latest
```

The binary lands in `$(go env GOPATH)/bin`. Her shell finds `ant` only when that directory is on `PATH`, so if it isn't there yet she adds it:

```bash
export PATH="$PATH:$(go env GOPATH)/bin"
```

With that done, `ant auth login` opens her browser, and the CLI stores an access token for the workspace she selects.